**Two digests that both start with `c`**

Both image digests published on December 15, 2026 for Claude Enterprise MCP tunnels begin with the letter `c`, so read the full values to tell them apart:

```text
sha256:c2c8d7e0b49f5cd892d76e9912d87a7c543d929425637d7d2fa7a57d1444f94b
sha256:c146ff0fe686494319ef97252d598165e0ae04f75ab0be15b1639bb4db176593
```

The upper value identified version `v0.4.9` of the tunnel client image, `tunnel-client`. The lower one identified version `v1.0.0` of the proxy image, `tunnel-gateway`. Together they were the images of release 3.0.0.